**Company branding in Claude Cowork**

Company branding in Claude Cowork brings an organization's own identity into the product. Cowork surfaces that branding for members, and part of it is a redesigned home screen tailored to the team. The feature applies to organizations on Team and Enterprise plans, where owners set it up from **Organization settings**.